**Q: We triage findings from the Claude Code Security Reviewer by severity. My understanding is that categories we add ourselves get rated on the same scale as the built-in ones. Correct?**

Correct. Custom categories that you add to the Claude Code Security Reviewer Action (`anthropics/claude-code-security-review`) through the `custom-security-scan-instructions` input fall under the same HIGH/MEDIUM/LOW severity guidelines as the default categories. Your instructions are appended to the existing security audit prompt, after the default "Data Exposure" category, so the same guidelines apply to both sets. A finding from a category you wrote and a finding from a default category such as Input Validation are both judged against HIGH, MEDIUM and LOW.